**Q: Which claude.ai Project does a Claude Code cloud session get reported under? I figured it would pick up `attributionProject` from my settings like a local session does.**

Cloud sessions have their own rule. Claude Code sends only the Project that Anthropic's servers assign, so the `attributionProject` setting and the other sources that local sessions consult don't choose it. Sending the assigned Project requires Claude Code v2.1.332 or later in the session's environment.

Even then, Claude Code might not send a Project if the session misses one of three requirements: being signed in with a claude.ai account, using the Anthropic API directly, or having `CLAUDE_CODE_ATTRIBUTION_HEADER` not set to `0`. Reporting usage by Project also needs a Claude Enterprise plan and eligibility for Project tags.